**Which AWS credentials a remote Bedrock session uses**

On a Linux or macOS SSH host, the sign-in for Bedrock comes from the host itself: Claude Code uses the profile there that carries the same name, and the AWS credentials on the person's computer are never sent over. This describes third-party (3P) deployments of Claude Desktop configured for Bedrock with a named AWS profile, which gained SSH Code sessions on 2026-11-24 in v7.37095.0. To restrict the hosts that people may open, an administrator uses `sshHostAllowlist`.